To find out whether a policy change actually loaded in an NVIDIA OpenShell sandbox used by Claude Managed Agents, view the revision history on the host with `openshell policy list "$sandbox"`, where `$sandbox` is the sandbox name. For the policy currently held by that sandbox, run `openshell sandbox get "$sandbox" --policy-only`. A reminder of the available policy operations (set, update, get, list and delete) comes from `openshell policy --help`.